Buyers at a bicycle shop paste links into an internal assistant and ask it to compare components. Some links lead to manufacturers' product pages, and others lead to specification sheets in PDF form. The shop's developer maintains one script that downloads pages and a second that extracts text from PDFs, then pastes the output into each prompt.

The web fetch tool on Claude Platform covers both jobs. Anthropic launched it in beta on September 10, 2025, allowing Claude to retrieve full content from specified webpages and from PDF documents. Two parts of that description match the shop's need. The buyers already know which addresses matter, and the tool works on specified pages. They also need complete specifications, and the tool retrieves full content. With the web fetch tool, Claude can retrieve the product page and the PDF sheet itself. The September 10, 2025 release was a beta.